**Skipping the worker's confirmation from C#, Java and the shell**

*Our tooling for self-hosted Claude Managed Agents spans a few languages. How do I tell each one to mark a work item stopped right now?*

Pass the force option on the beta stop call. Its spelling varies:

| Language | Option |
| --- | --- |
| C# | `Force = true` |
| Java, Rust | `.force(true)` |
| CLI (`ant beta:environments:work stop`) | `--force` |
| Python | `force=True` |
| Go | `BetaSelfHostedWorkStopRequest: anthropic.BetaSelfHostedWorkStopRequestParam{Force: anthropic.Bool(true)}` |

With it, the item becomes `stopped` immediately instead of waiting for the worker to confirm. Keep in mind that `stopped` then describes the work item only: an in-flight tool call continues until the worker detects the stop on its next heartbeat.